Priya administers Slack for a university lab and prefers not to configure each channel by hand. She set a channel to follow whatever is configured above it, yet `@Claude` still doesn't answer questions there.

In Claude Tag, Anthropic's Slack app for teams, that choice is the **Inherit** option of the **Claude Tag version** setting. **Inherit** works only when the workspace, or the **Slack** page above the workspace, is set to **New**. Priya should check those higher levels. She opens the workspace's page under **Claude's access > Channels** and sets **Claude Tag version** to **New** on the **Advanced** tab. She also opens `claude.ai/admin-settings/claude-tag/channels/slack` and does the same there if it shows **Legacy (disabled)**, the label for the retired earlier Claude in Slack. Team plan organizations with the single **Respond in channels** switch don't have these controls.